**Decision guide: prose, list, table, figure or appendix?**

A writer preparing a report for the clinical-trial-forecast skill in Anthropic's anthropics/life-sciences repository must decide where each piece of material goes. The skill's report style guide settles most cases.

**If the material is reasoning,** write it as prose in the narrative. The narrative tracks the simulation model's stages and gives the data and modelling choice behind every adjustment. Tables hold the numbers and figures support the case, but the argument is carried by sentences.

**If it is exact mathematics, parameters, scenarios or validation,** it goes in the appendix.

**If there are 3 or more comparable numbers,** use a table. A short paragraph beneath it explains each row's contribution and weight. At more than about 7 columns, two stacked tables replace the wide one so that it fits a page.

**If a sentence lists more than three items,** such as countries, dates or trials, convert them to a sub-bullet list or a table. Each bullet is one full sentence on its own line, because lists render only that way.

**If a sentence is growing,** check the hard limits. None may exceed 30 words, and a section's mean stays under 22. A semicolon can join two clauses but not three, and a parenthetical aside stops at eight words. These limits outrank the softer targets of 12–22 words per sentence and 18–30 words per evidence sentence.

**If it is a figure,** keep it only when a one-sentence caption can state its takeaway.

**If it needs a title,** report parts take level-2 headings and trial or stage subsections take level 3. Labels inside a block are bold run-in text.

The guide's stated goal is a short, skimmable report, sometimes read on a phone. A specialist should be able to read a section in ten minutes and trust every number.